# How to update base URL code in the Claude Java SDK for API version 2026-10-21

The Claude Java SDK release for API version `2026-10-21` changes how base URLs are read and set, compared with v2. Work through these three steps when upgrading.

**1. Replace `getBaseUrl()` on `AnthropicBackend`.** The getter is gone. Its replacement, `baseUrl()`, gives you the identical value, so this edit is a rename.

**2. Replace `getBaseUrl()` on `FoundryBackend`.** This class loses the getter as well, and `baseUrl()` is again the method to call. What comes back is the URL that requests are sent to. If you configured a base URL, it is that one. Otherwise it is the URL built from the resource. In both cases the value ends in `/anthropic`, so check any code that compares the result with an expected string.

**3. Give every hand-built `HttpRequest` a base URL.** Search for `HttpRequest.builder()` in your own code, including interceptor tests. In v2, `build()` accepted a builder with no base URL and produced a request whose `baseUrl()` was `null`. The same call now throws an `IllegalStateException`. Add the missing line:

```java
HttpRequest request = HttpRequest.builder()
    .method(HttpMethod.GET)
    .baseUrl("https://api.anthropic.com")
    .build();
```

Requests created by the SDK need no attention, since they carried a base URL already.

While editing builders, pass a plain, non-null string. The overload `baseUrl(Optional<String>)` has been removed, and `baseUrl(String)` has stopped accepting `null`. On the reading side, `HttpRequest.baseUrl()` keeps its `String` return type and is never `null` anymore, so null checks around it can be deleted.